**Claude Tag memory: what does it read and write in public channels, private channels, and group DMs?**

The rules depend on where in Slack Claude is working. Channel notes cover one channel, and workspace notes cover what applies across the workspace.

- **Public channel:** Claude reads that channel's notes and the workspace notes. It saves to the channel's notes, or to the workspace notes for something that applies across the workspace.
- **Private channel:** Claude reads that channel's notes plus the workspace notes, which are read-only there. It saves to that channel's notes only.
- **Group DM:** Claude reads and saves that group DM's notes only.

Other workspaces stay separate. When a public channel becomes private or a guest joins, the limits apply only after Claude receives and processes the change from Slack.